A junior developer at a logistics software company is building an internal tool to edit customer records held in the Claude API. His first draft puts the company's own customer number, `user_12345`, into the URL, and he isn't sure which headers the call takes.

The record he is editing is a user profile, which describes an entity that the platform serves through the API. The beta Update User Profile endpoint, `POST /v1/user_profiles/{user_profile_id}`, expects the profile's own ID in the path, and that ID has the form `uprof_...`:

```
POST /v1/user_profiles/uprof_011CZkZCu8hGbp5mYRQgUmz9
```

So his tool has to put each customer's `uprof_` ID in the URL, not the company's internal number. The endpoint lists three headers, all optional: `anthropic-version` (a string), `anthropic-beta` (an array of beta values) and `anthropic-workspace-id` (a string).